**Our agent delegates to subagents. Is it safe to run every subagent tool call as soon as its event shows up?**

Make two checks first: does the call already have a result, and has its thread terminated? If either is true, don't start it.

In a Claude Managed Agents session with async tools, the server can close a call before you answer and write an error result for it. For a subagent's call, a copy of that result usually reaches the primary thread's stream, and it sometimes arrives before the call's own event. Record the IDs of calls that have results as those results arrive, and compare each new call against them. Because the copy comes usually and not always, also track `session.thread_status_terminated` events so that you can drop calls from terminated threads.